**Q: I'm new to the Claude Messages API and want to log token counts. What numbers does `MessageDeltaUsage` give me, and can any of them be missing?**

`MessageDeltaUsage` reports four token counts, and each one is cumulative:

- `input_tokens`: input tokens that were used.
- `cache_creation_input_tokens`: input tokens used to create the cache entry.
- `cache_read_input_tokens`: input tokens read from the cache.
- `output_tokens`: output tokens that were used.

The three input counts are typed `number or null` with a minimum of 0, so your logging code should handle a null in `input_tokens`, `cache_creation_input_tokens` or `cache_read_input_tokens`. By contrast, `output_tokens` is typed `number` and is always a number.